**Asking Zoom's API which scopes a token holds**

For checking a Zoom access token's scopes (its API permissions) from the command line, the partner-built Zoom plugin in Anthropic's knowledge-work-plugins repository offers one `curl` call. The plugin's OAuth scopes-architecture guide sends the access token as a bearer credential in the `Authorization` header, and the address it targets is `https://zoom.us/oauth/token`. Replace the placeholder `{access_token}` with the token being checked.

```bash
curl -H "Authorization: Bearer {access_token}" https://zoom.us/oauth/token
```